After a full day of revisions, a screenwriter's assistant returns reasoning that stops midway and no dialogue at all. The tool runs on Claude Haiku 4.5 with thinking and a scene-retrieval tool, and the session has never been trimmed.

The conversation reached its context window limit during thinking. The window (200k tokens on Claude Haiku 4.5, 1M on most Claude models) holds the history plus the new output, thinking included. Thinking precedes the text response, so when the limit falls inside the thinking block, the output is truncated there and the turn has no text response.

The developer can estimate each request beforehand with the token counting API and watch the `usage` field. Server-side compaction, which summarizes earlier conversation automatically, is the primary strategy for long sessions, but it is in beta for Claude 4.6 and later models and Claude Mythos Preview, so it would mean changing models.